To place a file in the container's input directory during a Claude beta Messages API request, a developer adds a content block to `messages` that names the file by its `file_id`. That string is mandatory, while `cache_control` is optional. The block type that performs this upload to the container is `container_upload`, shown here as the only element of a user message's `content` array.

```json
[
  {
    "role": "user",
    "content": [
      {"type": "container_upload", "file_id": "FILE_ID"}
    ]
  }
]
```